**IAM grants don't pass CMEK verification on AWS KMS**

Giving Anthropic's role access through IAM, rather than through the key policy, is a cause of failed verification for a customer-managed encryption key (CMEK) on AWS KMS. The role's permissions have to be written into the policy attached to the key. To see what that policy currently holds, substitute your region and key ARN into the `get-key-policy` command:

```bash
aws kms get-key-policy --region <REGION> --key-id <KEY_ARN> --policy-name default
```